A QA lead named Beatriz wants every tester on the exact plugin code she checked last week. Her workaround is asking the plugin's author not to push anything new for a while.

Pinning the plugin's entry in her Claude Code `marketplace.json` removes that request. The `github`, `url`, and `git-subdir` plugin sources share two fields. `ref` names a branch or tag and defaults to the repository's default branch. `sha` is a full 40-character lowercase commit SHA, so a shortened hash doesn't qualify.

```json
{
  "name": "test-kit",
  "source": {
    "source": "github",
    "repo": "your-org/test-kit",
    "ref": "main",
    "sha": "a1b2c3d4e5f60718293a4b5c6d7e8f9012345678"
  }
}
```

When both fields are set, Claude Code checks out `sha`, so testers get that commit rather than the latest one on `main`.